After a small dependency bump, a hotel housekeeping app stops compiling. Months earlier, its developer had imported an exported but undocumented helper from the Go library used to call the Claude API, assuming that only a major release could alter it.

The Anthropic Go SDK generally follows SemVer (semantic versioning) conventions, with stated exceptions. Two kinds of backward-incompatible change may be released as minor versions:

1. Changes to library internals that are technically public but not intended or documented for external use.
2. Changes that aren't expected to impact the vast majority of users in practice.

The borrowed helper belongs to the first kind. Moving that code onto documented parts of the SDK takes it out of that category, though the second exception can still apply, so the app's tests should run on minor upgrades too. Questions and bug reports go to the issue tracker at `github.com/anthropics/anthropic-sdk-go/issues`.